**Lecture notes: why a range tells you more than a single number**

Today's data come from Anthropic's test of effort, the Claude API setting for how many tokens Claude spends on a response. One prompt was sent at each level. It described 6 engineers with a monolith and 40 deploys a week, asked whether they should split it into microservices, and requested a recommendation in under 200 words.

First ask where the numbers came from. They are ranges over three runs on Claude Opus 5.5, even though the accompanying Python sample names `claude-opus-5-6`. Another prompt or another model produces other counts.

Here are the lower three levels. Thinking tokens are those that Claude spent thinking.

| Level | Thinking tokens | Output tokens |
| --- | --- | --- |
| `low` | 14–16 | 468–495 |
| `medium` | 77–97 | 540–569 |
| `high` | 19–116 | 450–578 |

The first two rows are narrow, and both show little thinking. At `low` the runs differed by only 2 thinking tokens, and at `medium` by 20.

The third row spans 97 tokens. Its bottom value, 19, is below the smallest `medium` value, 77, which means that one `high` run thought less than every `medium` run. A student who had seen only that run would have ranked the two levels in the opposite order from a student who saw the run with 116. The remedy is to use many prompts and compare averages.

For homework, swap the microservices question for real requests from an app of your own. Record the counts, and read what Claude wrote at each level too.